Lucia, an editor at a trade magazine on a Claude Team plan, pastes an article link into a task and Claude reads the page without trouble. She is puzzled, because IT told her outbound access was restricted and that site was never approved. She wonders whether something is misconfigured.

Nothing is broken. Claude Cowork read the page with its web fetch tool, which runs server-side. The organization's network egress permissions, the outbound access settings under **Code execution** in **Organization settings > Capabilities**, don't apply to web fetch.

The tool has its own boundary instead: it is limited to search results and URLs the user has shared. Lucia's link qualified because she supplied it herself. When she wants Cowork to read a particular page through web fetch, sharing its URL in the conversation brings it within that limit.